Oleksandr administers Claude Code for an enterprise team and has blocked a handful of plugins through organization policy. He asks whether developers can still come across those plugins while browsing a marketplace and turn them on anyway.

Since Claude Code 2.1.85, they cannot. Plugins blocked by organization policy in `managed-settings.json` can no longer be installed or enabled, and they are hidden from marketplace views.

Oleksandr also wants to name which channel plugins are acceptable, rather than only listing the ones he rejects. Claude Code 2.1.84 added a managed setting for that, `allowedChannelPlugins`, which lets team and enterprise admins define a channel plugin allowlist. The policy block in `managed-settings.json` covers the plugins he has ruled out, and `allowedChannelPlugins` holds the channel plugins he permits.